**Skills for AI coding agents**

Skills are folders of instructions and resources. An AI coding agent with Skills support loads a skill when it is relevant to the work at hand, and the contents teach the agent how to perform a specialized task. Creating MCP Apps, the interactive UI applications of the Model Context Protocol (MCP), is one such task, and the `create-mcp-app` skill covers it.